The refresh error “Couldn’t verify access” has three possible explanations in Claude Platform's Verification Portal. Someone may have removed the access to the linked cloud account. The access may exist but have been set up in a way that the portal no longer accepts. Or it may never have been set up at all. In each case the account stays linked, and the fix is to grant the access again, starting from **Link account** on the **Linked accounts** page.